Under the legacy tool type `code_execution_20250522`, Claude's code execution tool had a single capability: it ran Python. Code execution is the Claude API feature that gives Claude a secure, sandboxed environment during a conversation. The versions that are current, starting with `code_execution_20250825`, support Bash commands and file operations. A task such as running a system command or editing a file belongs with one of those current versions, and existing Python execution keeps working on them exactly as before.